**Batch results in Python: how do I tell which answer belongs to which prompt?**

Match on `custom_id`. When you create a batch with Anthropic's Message Batches API, you label every request with a `custom_id` of your choosing, such as `question-0`. Each item that the Python SDK yields from `client.beta.messages.batches.results(batch_id)` carries that same label, plus a `result` object whose `type` tells you how that particular request turned out, for instance `"succeeded"`.

```python
outcomes = {}
for result in client.beta.messages.batches.results(batch_id):
    outcomes[result.custom_id] = result.result.type

print(outcomes["question-0"])
```

A result labeled `question-0` is therefore the outcome of the request you submitted under the name `question-0`.